**`Auto isn’t available for this task. Switched to Manual.` and `Couldn’t switch to Auto.`**

Either message in Claude Desktop on third-party (3P) with an LLM gateway means that Claude Code can't run Auto mode for the task. One possible reason is that the task's model doesn't support Auto mode. The user should pick a model that does support it, and then pick **Auto**. On some installs, these messages still show the labels `Automatically approve` and `Manually approve`.